Matching the token spending of a Messages API integration inside Managed Agents takes an explicit setting, because the two products do not share a default level for every model. For some Claude models, an agent left unconfigured runs at a different level than a Messages API request left unconfigured. To fix the level, a developer puts a value on the agent's model object or in a session's model override. The field to set in either location is `effort`.